**Desktop 3P settings and Claude Code in the terminal**

The Enterprise Admin Console has a group of fields under **Organization settings > Desktop 3P**, and Claude Code in the terminal follows many of them. The fields it applies sit on six pages: **Connection**, **Capabilities**, **Connectors**, **Plugins**, **Telemetry & updates**, and **Appearance**. Not every field carries over. Some, such as **Desktop telemetry export level**, have no effect in the terminal, and several others need a minimum Claude Code version before they take effect.